# Troubleshooting: a tenant usage key is refused

**Applies to:** tenant usage keys (beta) in Claude for Government. These keys read usage and estimated cost across a tenant's organizations through the Analytics API.

**Symptom:** requests fail whatever dates or organizations they ask for. Four errors point at the key or the tenant's access, and each has a different remedy.

### 400 `tenant_usage_keys_disabled`

The **Tenant usage keys** setting is off for the tenant. In the tenant admin portal, go to **Settings > Config**, expand **Tenant usage keys** under **Admin Console**, turn on its switch, and click **Save changes**. Turning the setting off refuses requests without revoking the keys. If the setting isn't visible, contact your Anthropic representative.

### 401 `invalid or revoked admin API key`

Check the key that the script sends in the `x-api-key` header, or create a new one. The full key is shown only once, at creation, so a copy that was lost or saved wrongly can't be viewed again in the portal.

### 403 `missing_scope` for `read:analytics`

The key lacks the scope for reading analytics. Go to **Settings > Admin API keys** in the tenant admin portal, select **Usage and cost reports** under **This key can read**, enter a name, and click **Create key**. Copy the key and store it safely before you click **Done**.

### 403 `tenant_usage_keys_unavailable`

Anthropic has turned these keys off for your tenant. Contact your Anthropic representative.

**A common mix-up:** `tenant_usage_keys_disabled` and `tenant_usage_keys_unavailable` look alike. The first is a 400 error that a tenant administrator fixes with a switch on the Config page. The second is a 403 error that reflects Anthropic's decision and goes to your representative.